Clearing an old laptop, the developer of a beekeeping advice app finds the folder used months ago to connect the company's Amazon S3 bucket to Claude Platform. It looks disposable, but it should be archived.

The bucket is customer-owned storage for Enterprise Frontier Safeguards (EFS, in beta), and rebuilding its IAM roles after they're removed depends on the original files:

- **Terraform:** rerun the apply command found in the header of the bucket's Terraform file, from the same folder, using the same region and values. Without the folder, contact your Anthropic account team at once.
- **Your own tooling:** re-create the roles under the same names, taking the trust policies and permissions from the file provided in the **Connect storage** dialog. Without that file, contact your Anthropic account team.